**I keep hearing that the Ralph Wiggum technique is "just a shell loop." Is that right? What would the loop look like?**

Yes, that belief is accurate. The help command of the Ralph Loop plugin for Claude Code presents the core concept of the Ralph Wiggum technique as a short Bash loop:

```bash
while :; do
  cat PROMPT.md | claude-code --continue
done
```

Each time around, the loop reads the prompt file `PROMPT.md` and pipes it to Claude, so Claude receives an identical prompt on every pass. The plugin itself does not need this external loop: it produces the same repetition inside the current Claude Code session by using a stop hook that intercepts Claude's attempts to exit.